**Q: When Claude Code fails to fetch a web page, I only get a one-liner like "The site refused Claude's visit". How can I see what actually came back?**

Press `Ctrl+O` in the terminal to see the full result that Claude received. This applies to these short messages from WebFetch, Claude Code's tool for fetching web pages:

- `The site refused Claude's visit`
- `The site's rules don't let Claude read this page`
- `The site says this page doesn't exist`
- `The site may be down, or Claude can't read this page's format`
- `Too many requests right now`
- `Something went wrong on our side, not on the site's`